# Worked example: making the Claude Code chat panel easier to read in VS Code

Priya finds the text in the Claude Code chat panel too small on her monitor. She first installed the Claude Code VS Code extension at version 2.1.339 in an up-to-date VS Code desktop app, so **New Look** (`claudeCode.newLook`), the setting that changes the design of the chat panel and the sessions list, is on by default for her.

She searches VS Code's settings for `chat font` and works through four settings.

**Conversation size.** She raises `chat.fontSize`, a value in pixels. The conversation text and the prompt box grow, and code blocks and tool output scale along with them. This setting requires VS Code 1.104 or later.

**Conversation typeface.** She sets `chat.fontFamily`, which picks the font for the conversation text and the prompt box. It also requires VS Code 1.104 or later.

**Diff size.** To enlarge diffs, she sets a pixel size in `chat.editor.fontSize`, which requires Claude Code v2.1.300 or later. Because New Look is on, the size she enters applies to code blocks and tool output as well as to diffs.

**Code typeface.** Last, she sets `chat.editor.fontFamily` to the font she prefers for code, which changes code blocks and tool output.

When Priya later opens VS Code's built-in chat, it has changed too. The chat font settings style both the Claude Code chat panel and the built-in chat.